"Top of your difficulty range" describes the recommended starting point with Claude Fable 5: a task harder than anything you would hand to prior models. Once you have picked it, give Claude Fable 5 three jobs. It should scope the task, ask clarifying questions, and then carry the work out. Testing the model only on simpler workloads tends to undersell its capability range, although it performs reliably on straightforward tasks too.